`user_profile.enforcement_action_opened` and `user_profile.enforcement_action_resolved` are the event types for enforcement actions on user profiles in the Claude API's beta webhooks. Both carry `enforcement_action_id`, the `enac_...` ID of the enforcement action that was opened or resolved, and `user_profile_id`, the ID of the user profile the action is on. They also have `organization_id` and the deprecated `id`, but no `workspace_id`.

```json
{
  "type": "user_profile.enforcement_action_opened",
  "enforcement_action_id": "enac_...",
  "organization_id": "<organization ID>",
  "user_profile_id": "<user profile ID>",
  "id": "<user profile ID, deprecated field>"
}
```